A consultant maintains three scripts for three clients on different clouds, and he rewrites the JSON payload by hand for each. Anthropic's Claude Messages API examples for Amazon Bedrock, Claude Platform on AWS and Google Cloud (Anthropic managed) send the same request body apart from the model ID, so one template can cover all three:

```json
{
  "max_tokens": 1024,
  "messages": [{"content": "Hello, world", "role": "user"}],
  "model": "claude-opus-5-5",
  "stream": false,
  "system": [{"text": "Today's date is 2024-06-01.", "type": "text"}],
  "thinking": {"type": "adaptive"},
  "tools": [
    {
      "input_schema": {
        "type": "object",
        "properties": {
          "location": {
            "description": "The city and state, e.g. San Francisco, CA",
            "type": "string"
          },
          "unit": {
            "description": "Unit for the output - one of (celsius, fahrenheit)",
            "type": "string"
          }
        },
        "required": ["location"]
      },
      "name": "name"
    }
  ]
}
```

For Amazon Bedrock he swaps `model` to `anthropic.claude-opus-5-5`. In this body `system` is an array of text blocks, and the tool has a `name` and an `input_schema`. Each example also passes the curl option `--max-time 600`. The URL and authentication still differ by platform.